A seat-based Claude Enterprise plan with Standard and Premium seats keeps working as it did before. Its seat types, its usage limits and its usage credit options all remain as they are until the organization migrates to the current usage-based billing model. The one constraint is duration: the seat-based model is not available to the organization beyond its next contract renewal.